Marta has just become office manager at a small design agency, and part of the job is keeping track of who has been asked to join the company's Anthropic organization. Her predecessor logged invitations in a spreadsheet by hand, and nobody trusts it anymore. She asks the agency's developer whether the real list can be pulled directly.

It can. The Claude API has a List Invites endpoint that returns the organization's invites. The developer sends a `GET` request to `/v1/organizations/invites`, whose full URL is `https://api.anthropic.com/v1/organizations/invites`:

```bash
curl https://api.anthropic.com/v1/organizations/invites \
    -H 'anthropic-version: 2026-10-21' \
    -H "Authorization: Bearer $ANTHROPIC_API_KEY"
```

The invites come back in the `data` array of the response, so Marta's report can be built from the organization's own records instead of the spreadsheet.